**Q: I saw `website-redesign` listed as part of the Website Redesign & Landing Page Design plugin. What kinds of jobs does that piece handle? Is it only for fixing up an existing homepage?**

Its scope is wider than homepages. The plugin's listing in the Claude marketplace gives `website-redesign` three kinds of work. One is producing a new version of someone's homepage or online shop. Another is creating a landing page for a business. The third is building a website like one the user links, which suits people who have no site of their own and want to start from a page they like. It is one of the plugin's two components, the other being Pagespool for Website Screenshots.